Before Claude can follow the instructions in an Agent Skill, it has to decide that the Skill applies to the task at hand. An author supports that decision by stating two things clearly: the job the Skill performs and the situations that call for it. Both belong in the metadata that Claude consults when deciding whether to trigger the Skill, which makes this small part especially important to get right. That metadata consists of the `name` and the `description`.